The `resolution` field of a spend limit increase request in the Claude API (beta) records how the request was resolved. It is `null` for as long as the request is pending. When the request was resolved in some way other than automatic approval, it holds an object whose `type` is `"decision"`. That variant covers an approve or deny call to the API, an admin's action in claude.ai, and an action by Anthropic.

```json
"resolution": {
  "type": "decision"
}
```